# Code review: a thinking-off request for Claude Sonnet 5.5

A pull request adds these fields to a JSON request body for the Claude API:

```json
{
  "model": "claude-sonnet-5-5",
  "thinking": {"type": "between_tools", "budget_tokens": 2000},
  "output_config": {"effort": "max"}
}
```

**Comment 1, on the `thinking` object.** The type is right, since `"between_tools"` is how Claude Sonnet 5.5 turns off up-front thinking. The `budget_tokens` field has to go. With `"between_tools"` or `"disabled"`, the object may hold `type` and nothing else, which also rules out `display` and `block_binding`. Leaving the field in produces a 400 `invalid_request_error` in the form `thinking.{type}.{field}: Extra inputs are not permitted`.

**Comment 2, on effort.** The `max` level won't be accepted here. Claude Sonnet 5.5 allows thinking off only at `high` effort or lower, as do Claude Opus 5 and Claude Haiku 5.5 with `"disabled"`. Both `xhigh` and `max` are over the limit and lead to a 400. The error text will say "when thinking is disabled", and that phrase applies to `"between_tools"` just as it does to `"disabled"`.

**Suggested change.** If the goal is an answer with no up-front thinking, send the type by itself and lower the effort:

```json
{
  "model": "claude-sonnet-5-5",
  "thinking": {"type": "between_tools"},
  "output_config": {"effort": "high"}
}
```

The author should confirm that no up-front thinking matters more than `max` effort for this feature, because the two can't be combined on Claude Sonnet 5.5.